Tasks created through the older `2025-11-25` flow of the Model Context Protocol (MCP) can stay readable and cancellable under protocol version `2026-06-30`. A server that implements both the `2025-11-25` Tasks specification and the Tasks extension SHOULD go on accepting `tasks/get` and `tasks/cancel` for those tasks from clients that use only the old declaration. For the extension itself, `io.modelcontextprotocol/tasks`, the server MUST regard those same clients as not having declared support. SEP-2663, created on 2026-04-27, sets these rules for clients declaring only the legacy `tasks.*` capability.